Not everyone has a fast machine, so a custom layout built with the Zoom Layers API should be tested on lower-end hardware. That recommendation comes from the performance considerations in the Zoom plugin's Immersive Experiences guide, found in Anthropic's knowledge-work-plugins repository. The guide also gives developers one numeric range to stay within, 0-10, and it applies to the layout's `zIndex` values.